**Decision guide: which Meeting Memory by Grain component fits the question?**

Meeting Memory by Grain is a Claude marketplace plugin that works from Grain meeting recordings. Four of its components respond to a question or request about past or upcoming meetings, and the plugin's listing describes when each one applies.

**Is the question about what was said or decided?** That belongs to what-did-we-say, which answers from the Grain meeting record with cited evidence. It is meant for questions such as what was decided and why, whether someone actually said or agreed to something, or what keeps coming up.

**Is the question about promises and action items?** The match is what-do-i-owe. This component recovers open commitments from Grain meetings and presents them as a ledger covering what the user owes, what others owe the user, and loose ends that have no owner.

**Is the question about the present situation?** The where-things-stand component reconstructs current state from Grain meetings over time. The listing points to it when the user asks where things stand or what the latest is on an account, project, topic or person, or wants to catch up after time away.

**Is a conversation coming up?** The prep-me component uses Grain meeting history to prepare the user for an upcoming conversation. It applies when the user asks for prep or a briefing on a meeting, person or account.

In brief, what-did-we-say concerns the record, what-do-i-owe concerns open commitments, where-things-stand concerns current state, and prep-me concerns the next conversation.